A mobile team is writing the backend for a bird-identification app, and it starts agent sessions on the company's own agent server. Since a model answers in the end, the team files a ticket asking for the secret that unlocks the model provider.

The ticket can be closed without handing it over. With self-hosted Claude Managed Agents, that secret is called the inference credential, and the server (`cma-server`) is its holder. The server runs the agent loop, calls the inference provider whenever the agent needs the model, and authenticates those calls with the credential. Applications don't need it. Neither do workers, the programs that run the agent's shell and file tools in your sandboxes.

The backend needs the server API key, which authenticates requests to your server. Workers that poll the server use an environment key.